A game studio keeps its dialogue-generation staging traffic in its own Claude workspace and wants a status page showing every ceiling that applies there. The first attempt shows only two numbers. The Rate Limits API endpoint `/v1/organizations/workspaces/{workspace_id}/rate_limits` returns, by default, only the overrides configured for that single workspace, meaning the values stored on it in place of the organization's. Passing `include_inherited=true` adds the values the workspace inherits from the organization. In the Python SDK, with an Admin API key:

```python
client = anthropic.Anthropic()

rate_limits = client.organization.workspaces.rate_limits.list(
    "wrkspc_01JwQvzr7rXLA5AGx3HKfFUJ",
    include_inherited=True,
)

for entry in rate_limits:
    for limit in entry.limits:
        print(f"{limit.type}: {limit.value} ({limit.source.type})")
```

Each value's `source.type` reads `workspace` for an override or `organization` for an inherited value. The default response suits checking which overrides were set, while the status page needs the inherited values too.